Every night, an agent for a second-hand record store compares the shop's vinyl prices with other sellers'. A typical run costs a few dollars, and the owner's nephew, who wrote it in C#, checks spending each morning in case one ran long.

Claude Managed Agents (beta) can impose the ceiling in advance. Anthropic recommends a `budget` on each session and each deployment, as a cap sized to what you expect a run to cost. The name is `Budget` in C# and Go. The amount is in cents, so "500" means $5. If he expects about five dollars a night, "500" is the amount that expresses it, and "5" would mean five cents.

He also adds a webhook alert for when a session reaches its budget, as recommended, so a capped run reaches his attention without the morning check.